# Code review: JavaScript for a dashboard embedded in an MCP App

This dashboard is a website that an MCP App in Claude loads in an `<iframe>` inside its view, the rendered instance of the app's UI. The browser treats the dashboard as a third-party frame, and the view's sandbox applies to it.

```js
if (confirm("Delete this report?")) deleteReport();
helpButton.onclick = () => window.open("https://help.example.com");
printButton.onclick = () => print();
```

**Line 1.** `deleteReport()` never runs, because `confirm()` returns `false` here. Build the dialog into the page. The same applies to `alert()` and `prompt()`, which have no effect.

**Line 2.** `window.open()` doesn't open anything, and switching to a `target="_blank"` link won't help. Post a message to the view. The view's script should verify `event.origin` before it sends `ui/open-link`.

**Line 3.** `print()` has no effect. Replacing it with a link to a PDF isn't a fix, since a link to a file doesn't download the file.

**The planned "Copy link" button.** Once Claude allows an origin for a view, that view and its embedded sites lose clipboard write, along with the camera, the microphone and location. Requesting them in `_meta.ui.permissions` doesn't restore them. Expect the loss in views that embed nothing as well: a directory connector's other views when its listing allows an origin, and every view of a custom connector (one that a user adds by URL).

The view's script can check what it received, after `app.connect()` resolves:

```js
await app.connect();
const granted = app.getHostCapabilities()?.sandbox?.permissions;
```

Every key in `granted` is a feature that Claude granted. Claude on mobile doesn't report these features.